A developer who wants Claude to run shell commands, edit files or search the web with built-in tools finds identical availability on two platforms: the Claude API and Claude Platform on AWS. Each one offers those tools in beta, for all models. The tools form the agent toolset of Claude Managed Agents, and the API that provides them on either platform is the Managed Agents API.